`--callback-port` is the `claude mcp add` option that, in the Asana V2 MCP setup for Claude Code, has to agree with the redirect URL registered in the user's Asana OAuth app. The Asana plugin's `/asana-setup` command uses 8080 in both places:

```
--callback-port 8080
http://localhost:8080/callback
```

The first line belongs to the terminal command and the second is the Redirect URL entered under **OAuth** in the Asana developer console. The port in the flag must match the registered redirect.